**Looking for the cause of a paused run**

A developer who wants to print why a workflow run paused will not find the cause in the pause event. With Claude Managed Agents (beta), a workflow run (one execution of the agent's multi-agent program) that pauses at the session's budget does announce the pause, though with no reason attached. One that pauses after an interrupt might announce nothing. The event in question is `workflow_run.status_idle`.